**Could reverting to our pre-upgrade config for self-hosted Claude Managed Agents mess up who signs in as whom? We changed identity settings since then.**

It could. The old files contain the old `auth.issuers`, the setting for sign-in issuers, and with a stale value one person might be able to pass as another. Replace it with the current value before starting the old release. While you're in those files, make two related edits. Update each credential that you replaced during or after the upgrade. Then compare against the new files and remove any access they no longer allow, such as a group's role or an allowed host, since the old files would otherwise grant it again.